# How to move a museum's archive-tagging job to the Claude Batch API

A museum wants subject tags for its digitized catalog records. Today a script calls the Claude API record by record, and the model uses a tool to look up the artist before answering.

1. **Confirm that nobody is waiting.** The Batch API fits work whose result no person is waiting for. Archive tagging qualifies. The visitor-facing gallery guide does not, so it stays off batch.

2. **Flatten the tool loop.** Fetch the artist record in advance and include it in the request, which turns the loop into a single call. Run the eval afterward. If flattening changes how the model reasons, for example because it used to choose a second lookup from the result of the first, the technique does not fit.

3. **Cache what repeats.** The tagging rules in the system prompt, and any tool definitions that remain, are identical for every record and would otherwise be billed again each time. Enable prompt caching, starting with automatic caching before considering an explicit breakpoint. The record text and artist data differ per request, so they belong in the user turn. Dynamic content above the breakpoint spoils the cache.

4. **Shorten the answer.** Show an example of the exact tag list you expect, since specifying the output shape is the main control on long visible responses. Set `max_tokens` only as a backstop. Add a stop-sequence sentinel so the model can exit early on records too sparse to tag.

5. **Read the cache numbers calmly.** Misses among batch requests that are processed concurrently are not cache breakers, so they are no reason to rewrite the prompt. When the cache already reads well, leave it alone.